The founder of a six-person design studio adds the Claude app to Slack, types her first request, and gets this back instead of help:

> This workspace isn't set up for Claude Tag yet. A workspace admin can run `@Claude connect`, or set it up here.

Claude Tag is Claude working inside Slack, and it needs the Slack workspace to be paired with a Claude organization on a Team or Enterprise plan. This reply, whether it answers a mention or a direct message, says that the pairing hasn't been made. The fix is to run the pairing flow: a Slack workspace admin sends `@Claude connect`, and the pairing code from Claude's reply is pasted on the setup page at `claude.ai/admin-settings/claude-tag`. When pairing succeeds, a mention in the workspace gets a reply. Direct messages on Slack Enterprise Grid can still redirect to setup for users whose home workspace the pairing doesn't cover.